**Q: Our frontend and backend live in separate GitHub repos. I figured that means two Claude Managed Agents sessions, one per repo. Right?**

One session is enough. A single Claude Managed Agents session can mount multiple GitHub repositories. Each one is a separate session resource (an item mounted into the session) with its own URL, mount path and authorization token. Your layout could look like this:

| Repository URL | Mount path |
|---|---|
| `https://github.com/org/frontend` | `/workspace/frontend` |
| `https://github.com/org/backend` | `/workspace/backend` |

In the Java SDK's beta Managed Agents API, you build one `BetaManagedAgentsGitHubRepositoryResourceParams` per repository and call `.url(...)`, `.mountPath(...)` and `.authorizationToken(...)` on each builder. The token field is filled in per repository, even when both resources are given the same token value.